**Can I see Claude spend per workspace, or per user profile, through the API?**

Yes. The Claude API's Get Cost By Dimension endpoint (`GET /v1/organizations/analytics/cost`) takes `workspace_id` and `user_profile_id` as `group_by[]` dimensions, returning one row per value that has cost in the range. To narrow the report, filter with `workspace_ids[]` (tagged workspace IDs, `wrkspc_...`) or `user_profile_ids[]` (tagged user profile IDs, `uprof_...`). Each filter holds up to 100 items.

```
GET /v1/organizations/analytics/cost?starting_at=2026-09-01T00:00:00Z&workspace_ids[]=wrkspc_...&group_by[]=user_profile_id
anthropic-beta: analytics-usage-cost-2026-08-24
```

That request splits one workspace's cost by user profile. The endpoint is in beta, so the header shown is mandatory. It needs an Admin API key or a key with the `read:analytics` scope, and organizations with HIPAA readiness enabled get a 400 error.